**A conversation over effort sweep results**

Two engineers are reading a Claude API sweep in which the same coding tasks ran once at `low` effort and once at `high`. Effort is the setting that scales a model's thinking and tool-call depth.

"The pass rates are one task apart," says the first. "Does that make `high` better?"

"Not from a single run. One or two tasks of pass rate is within noise, and so is a few cents of mean cost. If those two settings are the real contenders, we repeat the trials and tell the team what the repeats cost."

"Suppose the gap disappears."

"Then the curve is flat, and the lower setting does this workload's work. If `high` pulled clearly ahead, we would call it steep: the extra spend is earning its cost, and we could quote the measurement. The third shape is mixed, where particular tasks flip between settings."

"Flat would be convenient."

"It would, so check the sample first. Curves are at their flattest on easy tasks. Did you include a case we already know is hard?"

"Only routine fixes."

"Add the concurrency bug from last month. Higher effort earns its cost in the hard tail, and this sample has no tail."

"And if that one fails at `low` and passes at `high`?"

"We have a mixed curve, and we list the tasks that flipped by name. They are the candidates for two further levers. One runs everything at a low setting and re-runs only failures at a higher one, which needs a usable failure signal such as tests. The other varies effort between user turns, raising it only for the turns that need it."